Example 1, "Basic Memory Usage", in the Claude Cookbook memory notebook shows Claude storing information with the memory tool for future reference. Its Session 1 runs on Claude Sonnet 4.6 by default and asks for a review of a multi-threaded web scraper. The scraper has a race condition bug, so it sometimes returns fewer results than expected and its count is inconsistent across runs. The Python code loads the sample as follows:

```python
with open("memory_demo/sample_code/web_scraper_v1.py", "r") as f:
    code_to_review = f.read()
```